**Our first-party Claude API organization handles heavy production load. Can I point all of it at our new Claude Platform on AWS organization on day one?**

Check your rate limits first. A newly created Claude Platform on AWS organization is placed on the Start tier, and it's independent of your existing organization.

Compare the new organization's limits with your production volume before shifting traffic. If they fall short, request higher limits in the Claude Console; Anthropic manages rate limits and quotas on this platform. Both organizations can serve requests in parallel, so the existing one can keep carrying load while you move workloads over gradually.